**Writing an internal policy. Can I state one standard replacement for all legacy workspace keys on Claude Platform?**

A single rule won't fit, because the right replacement depends on where each piece of code runs. Write the policy with three branches:

- **Workloads that have an identity provider** move to Workload Identity Federation, which needs no long-lived key.
- **Code that a developer runs on their own computer** moves to CLI sign-in.
- **All other code** moves to a personal or service account key.

In the third branch, a tool that only one person runs gets a personal key, which acts as that person with their roles. A shared or unattended workload gets a service account key, which keeps working when an individual leaves. New integrations that use a key should also take one of these two types, since workspace keys are legacy.